**The `--approve-harness` gate**

`--approve-harness` is a flag on the eval runner used in the `/claude-api hillclimb` workflow. It marks the point against which the listed harness files (runner script, grader, files the eval command executes) are later compared. An unreviewed edit to one of them then shows up as a stopped round instead of an eval that has silently become different. The gate has a limit: it notices changes only in the files it digests. The boundary itself is the session allowlist for the runner command.